Three admins at a publishing house are reviewing their Claude Enterprise setup, and each keeps notes in a separate spreadsheet. One has decided a setting is an acceptable risk, another has flagged it, and nobody can tell which decision stands. Attestations in the Claude Enterprise security center address this by giving admins a shared workspace for security reviews. The security center is a page in Organization settings, announced in beta on November 5, 2026, that compares the organization's settings with Anthropic's recommended configuration. With attestations, the admins can work through the review process together once. They record the current state of each control, accept risks, and flag issues in one place, so the three spreadsheets give way to a single shared record.